**Which header carries `2026-10-21` and which carries `managed-agents-2026-04-01`**

Two dated values appear in Anthropic's example request for listing a session thread's events with Claude Managed Agents on Amazon Bedrock. The plain date `2026-10-21` goes in a string header, and `managed-agents-2026-04-01` goes in a header typed as an array of AnthropicBeta values. The beta List Session Thread Events endpoint marks both headers as optional.

```
anthropic-version: 2026-10-21
anthropic-beta: managed-agents-2026-04-01
```

The first header is `anthropic-version`, and the second is `anthropic-beta`.